A news app uses a small model to tag headlines and a larger one to write briefings. The developer wants both workloads routed for the best availability, with no surcharge, and needs to know whether each model allows it on AWS.

The global endpoint of Claude in Amazon Bedrock does this: it routes dynamically across all available regions and carries no pricing premium. It is available for ten models:

- Claude Fable 5.1 and Claude Fable 5
- Claude Opus 5.5, Claude Opus 5, Claude Opus 4.8 and Claude Opus 4.7
- Claude Sonnet 5.5 and Claude Sonnet 5
- Claude Haiku 5.5 and Claude Haiku 4.5

Tagging with `anthropic.claude-haiku-4-5` and writing with `anthropic.claude-opus-4-8` both qualify. Access is a separate matter that Amazon Bedrock sets per model. Claude Haiku 4.5 and Claude Opus 4.8 are open to all Amazon Bedrock customers.